# How to attach artifacts to eval results in the claude-api skill

When eval cases for a Claude app consume or produce files, the runner declares them as attachments, and the full report viewer (`build-report.mjs`) of the claude-api skill renders them. The steps below cover a case that reads a PDF and produces an HTML page.

**1. Put the input on the results row.** Each case has a row in `results.jsonl`. Add the input file there, and the full viewer displays it above the first user turn:

```json
"attachments": [{"kind":"pdf","ref":"baseline/inputs/case_3.pdf","alt":"source doc"}]
```

**2. Save the output under the variant directory.** A variant is one version of the app being measured, stored in a directory such as `baseline`. Here the generated page is written to `baseline/out/case_3.html`.

**3. Attach the output to the turn that made it.** The trace is the per-case transcript file, and the attachment belongs on the producing turn:

```json
{"role":"assistant","content":"...","attachments":[{"kind":"html","ref":"baseline/out/case_3.html"}]}
```

**4. Write every `ref` relative to the flow root.** The flow root is the eval's directory, `.claude/hillclimb/<flow>/`. Both examples start at `baseline/` for that reason. The rule holds whether the full builder or the lite builder (`build-report-lite.mjs`) generates the report.

**5. Use one slot per artifact.** Fenced `html`, `svg` and `json` blocks inside an assistant turn's `content` receive a "Render" toggle automatically in the full viewer. That toggle is switched off on any turn that already carries attachments. List the output once in `Turn.attachments`, the turn's `attachments` field, and skip both the extra screenshot file and any reliance on a fenced copy in the response text. The structured slot is then the single source for the artifact.